Route setters at a climbing gym make two kinds of small change to their assistant's wall log: correcting a grade and adding a new route at a chosen spot. The developer has been rewriting the whole file for both. The Claude API's memory tool, which keeps files under `/memories` through a handler in the application, offers two commands for partial edits.

`str_replace` locates its target by text. The value of `old_str` has to appear verbatim, exactly once:

```json
{"command": "str_replace", "path": "/memories/wall.txt", "old_str": "Arete: V3", "new_str": "Arete: V4"}
```

`insert` locates its target by position, given in `insert_line`:

```json
{"command": "insert", "path": "/memories/wall.txt", "insert_line": 2, "insert_text": "Slab: V1\n"}
```

Both commands edit existing files. When either one receives a directory as its path, the handler should respond with a "file does not exist" error.